Marta runs operations for a furniture distributor and spends her day in Microsoft Excel, PowerPoint, Word, and Outlook. She has two recurring frustrations. Claude only sees the document in front of her, and she retypes the same long instructions whenever a familiar task comes around.

The Claude for M365 add-ins (Claude for Excel, PowerPoint, Word, and Outlook) have one extension for each problem. Connectors link external tools and supply context from outside the open file or email. Skills are reusable task recipes.

When Marta signs in directly with her Claude account, she enables both in her Claude settings. In an add-in, she clicks the **+** button below the chat input and selects **Connectors** to see the available options, and she types `/` in the sidebar to list the Skills for that app.